**Writing tool hints in snake_case**

Python developers who prefer snake_case keyword arguments can use them for tool hints once they run Python Agent SDK 0.2.140 or later; earlier versions don't offer those names. On the Agent SDK's own `ToolAnnotations` class, passing `read_only_hint=True` has the same meaning as passing `readOnlyHint=True`, and the other hints have the same pair of spellings. Attribute access afterwards is a separate matter that depends on whether `mcp` 1.x or 2.x is installed.

```python
from claude_agent_sdk import ToolAnnotations

annotations = ToolAnnotations(read_only_hint=True)  # needs 0.2.140 or later
```